`runner.params[:messages]` is the messages array of the beta tool runner in the Claude API's Ruby SDK, and it is the place to change tool results. The Ruby runner appends results automatically and has no hook that returns them. After `runner.next_message` returns, the results of that turn's tools are the array's last entry:

```ruby
message = runner.next_message
tool_results_message = runner.params[:messages].last
```

Edits have to be made at this point, before the next request sends the results to Claude.